Amazon Bedrock, Amazon Bedrock (bedrock-runtime) and Claude Platform on AWS are three separately named AWS offerings, and each one supports Claude's Messages API. On every one of the three, the status is "Available" for all models. The Messages API gives direct model prompting access, so developers can use it to write their own agent loops with fine-grained control on any of these AWS offerings.